Ravi builds a Go dashboard for warehouse supervisors. He wants his own code to decide when each exchange with Claude happens, so that he can refresh a progress panel between them, instead of letting the whole conversation run in one call.

For this degree of control, the Anthropic Go SDK's `BetaToolRunner` (created with `client.Beta.Messages.NewToolRunner`) has `NextMessage()`. Each call advances the conversation by one turn and returns a message and an error. The end is signaled by a `nil` message, which means the conversation is complete and the loop should break.

```go
for {
	message, err := runner.NextMessage(ctx)
	if err != nil {
		log.Fatal(err)
	}
	if message == nil {
		break // Conversation complete
	}
	// Process the message...
}
```

Ravi places his panel update where the message is processed, after the error check and the `nil` check.